# Inference hooks in the Compliance API's effective settings

Inference hooks let an organization's own endpoint give a verdict on a prompt. The Compliance API reports their configuration through GET `/v1/compliance/organizations/{organization_id}/settings`, in the setting named `inference_hooks_configuration`. That setting appears only while `inference_hooks_enabled` is true and an endpoint has been saved; without it, no prompt is inspected. Its fields answer three questions.

**Which requests are inspected?** `rollout_percentage` is the share of requests inspected, on a scale from 0 to 100. `rbac_inclusion_enabled` narrows the population: when true, only members of selected custom roles are inspected, and requests with no member behind them, such as API key requests, go uninspected.

**What is inspected?** `validate_prompts` tells you whether prompts are inspected while `enabled` is true, where `enabled` means the endpoint is asked for verdicts. `validate_tool_calls` extends this to tool use: when true, the tool calls of an inspected request also wait for a verdict before running. Tool call validation depends on prompt validation, so `validate_tool_calls` reads false whenever `validate_prompts` is false.

**What happens with the verdict, or without one?** `prompt_verdict_timeout_ms` is the maximum wait for a verdict on a prompt, in milliseconds. A request that gets no verdict is handled according to `fail_mode`, which has two values: `fail_open` lets the request through and `fail_closed` blocks it. `shadow_mode` overrides this. While it is true, verdicts are recorded and nothing more, so no request is blocked, even under `fail_closed`.